**We're on the Google managed offering. `AnthropicGoogleCloud`, right?**

*Our platform team said we use Claude Models on Google Cloud (Google managed). The class with "GoogleCloud" in its name looks like the obvious pick for my Python code.*

The name is misleading in your case: you want `AnthropicVertex`. The Anthropic Python SDK has one client for each Google Cloud offering. `AnthropicVertex` is for the Google managed one:

```bash
pip install "anthropic[vertex]"
```

```python
from anthropic import AnthropicVertex
```

`AnthropicGoogleCloud` is a separate client for Claude Models on Google Cloud (Anthropic managed). It is in beta and installs with `pip install "anthropic[google_cloud]"`. Both classes are included in the base `anthropic` package, and each extra adds the dependencies for its own client.